**Should I ask Anthropic why my call was refused with a 403? We use Claude Models on Google Cloud (Anthropic managed).**

Look at the Google Cloud side first, because Google Cloud checks each request before forwarding it to Anthropic. Work through three items:

1. Confirm that `claude.googleapis.com` is enabled on your project.
2. Confirm that the caller's IAM role allows this request.
3. Read the error text. If it says `Permission 'UNKNOWN' denied`, inspect the request's path.

The third case misleads people, since it sounds like a missing grant. It actually means Google Cloud doesn't offer the route you called, so no IAM role will fix it and the path is the thing to examine.